Marketing has a launch email ready, and the developer just announced that the company's plugin passed Anthropic's checks. Before sending, a colleague tries to install it from the Claude directory and can't.

The Claude directory developer portal at claude.ai/directory/manage shows the plugin bundle as **Approved**. That status means the version passed and isn't live yet. It doesn't mean people can install the plugin: a plugin is installable only once its status is **Published**.

To learn what stands between the two, the developer reads the card under the status. It says who publishes the version, which is one of three: an Anthropic reviewer, the developer, or the directory by itself. Whoever the card names acts next. The launch email should wait until the status changes to **Published**.